The `x-mcp-header` mechanism in SEP-2243 (created 2026-02-04) mirrors parameter values from a Model Context Protocol request body into custom HTTP headers on the Streamable HTTP transport. Its scope is `tools/call` requests only. The reason is structural: tools are the only MCP primitive with an `inputSchema` that supports JSON Schema extension keywords, and the annotation is such a keyword. This scope reflects the design as accepted in the Final SEP, and the current MCP specification is the authority on any later change.